**A few of us want a place to discuss an MCP topic without committing to deliverables. Do we open a pull request to get an Interest Group going?**

You start on Discord instead. SEP-2149 (Final, created 2025-01-15) says forming a Model Context Protocol Interest Group (IG), the discussion-oriented group type, begins with filling out the creation template in the `#wg-ig-group-creation` channel on the MCP Discord. A Core Maintainer then reviews the proposal.

Sponsorship is required: the IG and its Facilitator or Facilitators, who lead the group operationally, must be sponsored by at least two Core Maintainers or by one Lead Maintainer. A single Core Maintainer is not enough. The charter comes afterward. Once the group is sponsored, the Facilitators organize it and create that document.